**Q: I heard that Delight.ai's engineers were already trying to build something like Claude's advisor tool before it shipped. Is that right?**

Yes. In Anthropic's Delight.ai case study, Sendbird engineer Clara Park was asked which recent Claude Platform capability had impressed her, and she picked the advisor tool, in which a faster, cheaper model runs a task and consults Opus only when it gets stuck. "That was exactly what we were trying to build ourselves," she said. Her reasoning was that lighter tasks don't need Opus on every turn, while genuinely complex queries do need its reasoning power. Her team wanted a system that could tell the two apart automatically, and she said the advisor tool solves the exact problem they were going after.